**Q: Who on the customer side should get our "connect your Claude billing" link? Their engineer? Their accountant?**

Job title doesn't decide it; the role in the Claude organization does. To approve your app for Linked billing, a beta Claude Platform OAuth feature that makes the customer's organization pay for your app's usage, the person must hold the Admin or Billing role in the specific Claude organization being linked. An engineer who has one of those roles there can approve, and an accountant who has neither cannot. Someone with neither role in any organization that's eligible to link gets no organization to pick, and your app receives `access_denied` if they go back to it.